`anthropic::types::beta::<resource>` is the naming pattern for Claude Managed Agents (beta) types in the Anthropic Rust SDK. The last segment matches the accessor in `client.beta().<resource>()`, so `client.beta().vaults()` works with types from `anthropic::types::beta::vaults`. The pattern identifies the module only. Exact type names are listed in the crate's `api.md` and in its source code, and they should be looked up there instead of guessed.

```rust
// Pairs with client.beta().agents()
use anthropic::types::beta::agents::AgentCreateParams;
```